**Am I right that when a Managed Agent makes up a helper agent on the fly, that helper doesn't get saved?**

You're right. The beta Claude Managed Agents API calls such a helper an inline agent: the agent defines it itself, either in a workflow run's plan or when it spawns a session thread, and the inline agent is not saved. Whether an agent may define inline agents at all depends on the `BetaManagedAgentsMultiagentInlineAgents` setting, which has an enabled variant and a disabled variant. The parameter form is `BetaManagedAgentsMultiagentInlineAgentsParams`. A predefined agent is the contrasting case, since it is a saved agent listed in `predefined_agents`.